**One tool entry, two kinds of result: a textbook passage on Claude's code execution tool**

The code execution tool lets Claude run commands and work with files in a sandboxed container during a Claude API request. Its declaration is short. There are two fields, both fixed, and nothing further to configure:

```json
{"type": "code_execution_20250825", "name": "code_execution"}
```

The `type` value chooses the version of the tool. The three current versions are `code_execution_20250825`, `code_execution_20260120` and `code_execution_20260521`. The `name` value has one permitted spelling, `code_execution`.

That single entry equips Claude with a pair of sub-tools automatically. `bash_code_execution` runs shell commands. `text_editor_code_execution` views, creates and edits files, which is also how Claude writes code. In the response, each `server_tool_use` block records one call and carries the sub-tool's name.

Results come in two layers. A shell call is answered by a `bash_code_execution_tool_result` block, whose `tool_use_id` repeats the `id` of the call. Inside it, the `content` object of a completed command has type `bash_code_execution_result` and holds `stdout`, `stderr`, `return_code` and a second field named `content`. This inner `content` is a list of captured files, and a command that only prints text, such as `ls -la | head -5`, leaves it as `[]`.

File operations use one outer type, `text_editor_code_execution_tool_result`, for all of their commands. The inner `content.type` tells them apart:

| Command | Inner `content.type` |
| --- | --- |
| `view` | `text_editor_code_execution_view_result` |
| `create` | `text_editor_code_execution_create_result` |
| `str_replace` | `text_editor_code_execution_str_replace_result` |

A parser therefore reads the outer type to learn which sub-tool ran and the inner type to learn which fields to expect.